# Worked example: one skill for a mixed fleet

An administrator wants every developer who uses the Code tab in Claude Desktop to have a skill called `release-notes`. Some developers run local sessions on Macs, some on Windows PCs, and one group opens SSH sessions to a shared Linux server.

**Step 1: choose the mechanism.** The fit is an enterprise skill, which is installed once on a machine and serves all of that machine's users. It covers both local and SSH sessions.

**Step 2: find where each session runs.** The skill must be on the machine that runs the session. For local sessions that is each user's computer. For SSH sessions it is each remote host, so the SSH group needs the file on the Linux server.

**Step 3: write the file to each platform's path.**

| Machine | Path |
| - | - |
| Macs | `/Library/Application Support/ClaudeCode/.claude/skills/release-notes/SKILL.md` |
| Windows PCs | `C:\Program Files\ClaudeCode\.claude\skills\release-notes\SKILL.md` |
| Linux server | `/etc/claude-code/.claude/skills/release-notes/SKILL.md` |

For another skill, replace `release-notes` with that skill's name.

**Step 4: confirm that skills load.** The administrator tests with a skill whose frontmatter sets only `name` and `description`. On a Mac, she starts a new session, sends a message, and then types `/` followed by the first letters of the skill's name in the prompt box. The skill shows up in the list. She repeats the check on a Windows PC and in an SSH session to the server, since each of those machines has its own installation.